**I'm writing a script to reconcile our user table against Claude Managed Agents. For each user I want every credential record that still exists, retired ones included. Will a plain list call do?**

A plain call misses the retired ones. Lists of vaults (per-user collections of third-party credentials) and lists of credentials exclude archived records by default. Add this parameter to bring them in:

```
include_archived=true
```

It applies to both kinds of list, so set it when listing vaults and again when listing credentials. Results are paginated and ordered newest first. The parameter can only surface archived records: deletion is a hard delete and the record is not retained. Vaults are in beta, so include the `managed-agents-2026-04-01` beta header.